**The `code` entry under `tools` in a Claude Approvals classifier**

`code` is an entry that you can list under `tools` in the `def.yml` file of a custom Claude Approvals classifier. It gives a run read-only copies of files in two places: at the pull request's head and on the default branch. The copies are not complete. Some files are left out, such as `CLAUDE.md`, `AGENTS.md`, `.claude/`, `.mcp.json`, and files whose names end in `.pdf`. Claude Approvals is a public beta for organizations on Team and Enterprise plans.